Offline unit tests for a property-management app need a fake response for the call that lists the organization's Claude events, and the developer would rather not guess field names.

That call is the Compliance API Activity Feed, `GET /v1/compliance/activities`. Its body puts activities in the `data` array, with the paging fields `has_more`, `first_id`, and `last_id` beside it. A realistic fixture is a `claude_chat_created` entry performed by a `user_actor`:

```json
{
  "data": [
    {
      "id": "activity_01DeFgHjKmNpQrStUvWxYzAb",
      "created_at": "2026-04-10T08:09:10Z",
      "organization_id": "org_01Wv6QeBcDfGhJkLmNpQrSt8",
      "organization_uuid": "abcdef01-2345-6789-abcd-ef0123456789",
      "actor": {
        "type": "user_actor",
        "email_address": "user@example.com",
        "user_id": "user_01TuVwXyZaBcDeFgH2JkLmN4",
        "ip_address": "192.0.2.34",
        "user_agent": "Mozilla/5.0..."
      },
      "type": "claude_chat_created",
      "claude_chat_id": "claude_chat_01CdEfGhJkMnPqRsTuVwXyZa",
      "claude_project_id": "claude_proj_01KGp4eZNug9ri4kE35RSppq"
    }
  ],
  "has_more": true,
  "first_id": "activity_01DeFgHjKmNpQrStUvWxYzAb",
  "last_id": "activity_01DeFgHjKmNpQrStUvWxYzAb"
}
```

User details such as `email_address` sit inside `actor`, while the chat and project IDs sit at the entry's top level. The name `type` occurs twice, once for the activity and once for the actor.